Searching file names for the word "internal" is how a bicycle manufacturer's developer planned to keep unannounced design documents out of Claude. The documents already carry Microsoft Purview sensitivity labels, which Inference hooks file checks (beta, Claude Enterprise) report directly.

Setup follows the **Turn on file checks (beta)** step. First the AI security server gets rules for file frames, the messages describing each covered upload, including one rule that reads `file.sensitivity_labels.type` in every frame. In Python:

```python
answer = frame["file"]["sensitivity_labels"]["type"]
```

The server must still return verdicts for prompts, because **Test connection** sends only a test prompt. Then an Owner or Primary owner turns on **Check files** and confirms. Order matters, since a server not updated for file frames normally allows every file. Before relying on the rule, the developer tests it with files that the company itself labeled.